**`precondition` in Update a Memory**

`precondition` is an optional body parameter, of type `BetaManagedAgentsPrecondition`, on the Claude API's beta Update a Memory endpoint. It states a condition that the stored memory must meet before the update applies. If the memory doesn't meet it, the request fails with HTTP status 409. Without `precondition`, the update is unconditional. In this body, the `content_sha256` placeholder stands for the expected hash of the stored memory:

```json
{
  "content": "Updated text",
  "precondition": {"type": "content_sha256", "content_sha256": "<64 lowercase hex characters>"}
}
```